**Troubleshooting: some requests in my message batch did not succeed**

*Symptom.* A batch sent through the Claude Message Batches API, which processes Messages API requests asynchronously, has ended, but the batch object's `request_counts.succeeded` is lower than the number of requests submitted. The `request_counts` field tallies requests by state, and `request_counts.errored` shows how many failed with an error.

*Diagnosis.* Each individual result has a `result.result.type`. Besides `succeeded`, the possible values are `errored`, `canceled` and `expired`, and they call for different responses.

For `errored`, look at the API error, which the TypeScript SDK (`@anthropic-ai/sdk`) exposes at `result.result.error.error`:

```typescript
if (result.result.type === "errored") {
  const apiError = result.result.error.error;
  if (apiError.type === "invalid_request_error") {
    console.log(`[${result.custom_id}] Validation error - fix and retry`);
  } else {
    console.log(`[${result.custom_id}] Server error - safe to retry`);
  }
}
```

*Validation errors.* The type `invalid_request_error` means the request itself must be corrected before you send it again. While reviewing its `params`, compare them with the options batches exclude. Batched requests may not set `stream`, `speed`, `fallbacks` or `max_tokens: 0`, and they may not use async tools, namely the wait tool or `status` on a `tool_result`. Parameters copied from code written for direct Messages API calls deserve a close look.

*Other errors.* Treat every other error type as a server error. Those requests are safe to retry.

*Expired requests.* A result of type `expired` should be resubmitted, for example as part of a new batch.

*Canceled requests.* The `canceled` type is a separate outcome from an error, so log it separately and decide whether you still want those answers.